**The reference answer as part of the measuring instrument**

An eval of a Claude API application compares model output with ground truth: the expected, or gold, answer attached to each case. A fault in that answer distorts the score whatever the model does, so three properties of the gold deserve attention.

The first is that it passes. Every case should come with at least one gold answer that the grader accepts, and feeding the reference through the grader is a quick spot-check. When all variants under test score 0% on a case, a broken case is the more frequent explanation than a hard one.

The second is that it is right. A practical test is to sample ten cases and derive the expected answers again, independently. Borrowing a popular dataset does not remove the need, since widely used benchmarks routinely contain meaningful label error. Wrong labels place a ceiling on measurable accuracy, and that ceiling has nothing to do with the model.

The third is that its origin is known. The origin should be asked about and stored as a tag with one of three values: human-written, human-verified, or a model's outputs. In the last case the record also names the model that produced them.

Origin matters because of reference-match scoring, which gives credit for resembling the gold. If the gold is a model's output, the credit goes to imitating that model and not to being correct. A model migration suffers most from this. Gold taken from the incumbent, the model currently in use, makes it look best by construction, while the successor is penalised for each difference in style.